The refresh token behind an `ant auth login` profile has a hard expiry. `ant` is the Anthropic CLI for the Claude API, and a profile is the saved OAuth login that it keeps on disk. The expiry does not slide with use, so a profile called every hour still reaches its deadline eventually. Once a previously working profile starts failing authentication, log in again before investigating any other cause:

```sh
ant auth login --profile <name>
```

Developers on the Ruby gem should first check that SDK's own guidance.